Logs from a TypeScript film-festival scheduler show a pending promise where each of Claude's completed replies should be. The developer called the right method on the live response but left out one keyword.

In the TypeScript SDK, the tool runner (beta) executes tools when Claude calls them. Created through `client.beta.messages.toolRunner` with `stream: true`, it yields a `BetaMessageStream` on every `for await` iteration. That stream is iterated with a second `for await` for events, and its `finalMessage()` method has to be awaited to get the accumulated message. With `listScreeningsTool` as the scheduler's own tool:

```typescript
const client = new Anthropic();
const runner = client.beta.messages.toolRunner({
  model: "claude-opus-5-6",
  max_tokens: 1024,
  messages: [{ role: "user", content: "What screens on Friday night?" }],
  tools: [listScreeningsTool],
  stream: true
});

for await (const messageStream of runner) {
  for await (const event of messageStream) {
    console.log("event:", event);
  }
  console.log("message:", await messageStream.finalMessage());
}
```